If Claude can't see the commands you ran in Command Prompt, or in Windows PowerShell with its default execution policy, the cause is that those terminals lack VS Code's shell integration. The Claude Code extension for VS Code depends on that feature to find terminal commands. You can still get the output to Claude from such a terminal by including it with `@terminal`.